**Deprecated parameter: model-level and version-level cutoffs**

A deprecated parameter on the Claude API can lose support at either of two levels. At the model level, a new model can reject it. At the version level, a new API version can remove it for every model. `temperature`, `top_p` and `top_k` show both: Claude 4.7 and later models and Claude Mythos Preview return a 400 error for non-default values on earlier versions, and API version `2026-10-21` removed the parameters.